A meeting notes product feeds very long transcripts to Claude and saves whatever comes back. After a move from Claude Opus 4.1 to Claude Opus 5.6, a few summaries end mid-sentence, yet no request failed and the app marked them complete.

The stop reason, the response field that says why generation ended, shows what happened. On Claude Opus 5.6, a response that fills the context window stops with `model_context_window_exceeded`. The model accepts a Messages API request as long as the input fits, so a response can reach the window limit partway through. Code needs a branch for this case, shown here with the Python SDK:

```python
response = client.messages.create(...)

if response.stop_reason == "model_context_window_exceeded":
    # Handle context window limit appropriately
    pass
```

Inside that branch, the notes app can flag the summary as incomplete instead of saving it as finished.